A documentation bot that edits Markdown files and runs sample scripts on Claude Opus 4.1, or an older Opus model, can't keep its tool layer as it is on Claude Fable 5.2. Equality checks on string parameters from tool calls have to tolerate a trailing newline, for example in Python:

```python
if value.rstrip("\n") == expected:
    ...
```

Whichever of the code execution, computer use and text editor tools the bot declares must be upgraded to the latest version. Code that relies on the editor's `undo_edit` command is removed, and the editor itself is named `str_replace_based_edit_tool`.